Claude needs no required context or setup to brainstorm gift ideas: the user opens a conversation and describes who the gifts are for. Three additions are optional. Web Search lets Claude find specific products and check local store availability. The Read and Write Apple Notes extension and the Read and Send iMessages extension, both installed in Claude for Desktop on a Mac, let it search notes and messages for forgotten gift hints.